When supervisors are promoted or transferred at a property management company, Lena wants her HR sync job to put them into the right Zoom Phone role, check who is in each role, and take people out. She already has scopes built on the `role` resource and wonders whether they are the ones listed for membership.

They are not. In the granular OAuth scopes reference that ships with the Zoom plugin in Anthropic's knowledge-work-plugins repository, membership endpoints use a separate resource name, `role_member`. Add members to roles uses `phone:write:role_member`, List members in a role uses `phone:read:role_member`, and Delete members in a role uses `phone:delete:role_member`. Each scope takes an `:admin` or `:master` suffix, giving her this admin-level set:

```
phone:write:role_member:admin
phone:read:role_member:admin
phone:delete:role_member:admin
```